Nadia maintains the website for a cycling club. Claude built her a gear-ratio calculator in a chat, and so far she has posted a plain link to it. She would rather have the calculator appear inside the club's own pages.

A published chat artifact can be embedded in another website. Publishing applies to legacy artifacts, the ones made in a Claude chat, on Free, Pro, Max, and Ultra plans, and it comes first: Nadia opens the artifact and clicks "Publish." After that she clicks "Get embed code," which gives her code to paste into the club's site. In the Allowed domains field she enters the websites that can embed the artifact. If the club has both a main site and an events site, she lists both, separated by commas.